# Project and home configuration in Claude Code

Claude Code keeps its configuration, including instructions, settings, skills and subagents, in a directory named `.claude`. There are two such directories, and they differ in reach. The `.claude/` directory inside a project configures that project. The `~/.claude/` directory in your home directory is its global counterpart, and whatever you put there applies to you in every project on that machine.

Most of the project directory is meant to be shared. When a project uses git, most of the files under `.claude/` belong in version control so that teammates receive the same rules, skills and subagents. Personal files are the exception: `.claude/settings.local.json`, for instance, should stay out of your commits.

Written instructions follow the same two-level pattern. A project's `CLAUDE.md` describes how Claude should work in that repository, and it is the place for conventions, common commands and architectural context. Claude Code loads it into context when a session starts. The global file, `~/.claude/CLAUDE.md`, also loads at session start, in every project on the machine, next to the project file. It suits preferences that hold everywhere, such as response style, commit format and personal conventions.

```text
my-project/
  CLAUDE.md                 instructions for this repository
  .claude/                  project configuration, mostly committed
    settings.local.json     personal, not committed
~/.claude/
  CLAUDE.md                 your instructions for every project
```

Both instruction files are loaded together, and if they contradict each other, Claude may follow either of them.